# Pull request description: always send both repository lists from our Go sync job

**Context.** The job updates a Bundle's repository access through the Claude Tag API (beta, Claude Enterprise only). Access lives in two lists: `repositories` grants write access and `read_only_repositories` grants read-only access. The Go SDK names them `Repositories` and `ReadOnlyRepositories`. C# uses the same spellings, and the Java and PHP SDKs name the read-only list `readOnlyRepositories`.

**Problem.** The job sent only the list that changed. The API answers `400` to a single-list update when an added entry would change access that the Bundle already grants:

| We wanted | We sent only | Code |
|---|---|---|
| Promote a read-only repository to write | `Repositories` | `repository_read_only` |
| Demote a writable repository | `ReadOnlyRepositories` | `repository_writable` |

The first message says "an entry would raise read-only access that the bundle grants; send `read_only_repositories` too". The second says "the bundle grants write access to what an entry names; send `repositories` too".

**Change.** Intended promotions and demotions now carry both lists. For runs that must not alter existing access, the job drops whatever `error.details.repositories` reports, which keeps the earlier read-only or write access.

**Size guard.** A list that gains an entry may have at most 1000 entries, or the API returns `repository_limit_exceeded`. The job checks this before sending. It applies a matching check to `plugin_ids`: at most 200 distinct IDs when a plugin is added, otherwise `plugin_limit_exceeded`. Both are `400`.

**Still possible.** `repository_limit_exceeded` also fires when the Bundle would have access in more GitHub accounts, or to more repositories in a single account, than a Bundle can. The job reports that to an operator, who sends a list within the limits. It doesn't automatically substitute `owner/*`, because that entry in `repositories` grants an entire GitHub organization.